Halfway through a session, a wedding-planning agent on Claude Platform on AWS needs to hear that the venue has moved indoors. The developer's first idea was to edit the agent's configured instructions, but in Managed Agents the agent's own `system` field cannot change during a session.

Mid-conversation system messages are the supported route. In Managed Agents, the app sends a `system.message` event, which applies to that turn and all later turns. On Claude Platform on AWS, ten models support this in Managed Agents: Claude Fable 5.2, Claude Fable 5.1, Claude Fable 5, Claude Opus 5.6, Claude Opus 5.5, Claude Opus 5, Claude Opus 4.8, Claude Sonnet 5.6, Claude Sonnet 5.5 and Claude Haiku 5.5.

The Messages API on that platform covers the same ten, so a companion chat feature can use the same model and append a `role` `"system"` message to `messages`.